A job-posting generator runs on Claude Models on Google Cloud (Anthropic managed). Its developer needs the workspace off the company's bucket and assumes that whichever option he picks can be undone in the same workspace next quarter.

The bucket is customer-owned storage for Enterprise Frontier Safeguards (EFS, in beta), and the option he is eyeing is the **Legacy ZDR** (Zero Data Retention) card, which the workspace's **Data retention** page in the Claude Console may list. Selecting it takes the workspace off EFS.

On Claude Models on Google Cloud (Anthropic managed), the way back to EFS after **Legacy ZDR** is to create a new workspace on the **Enterprise Frontier Safeguards** card. If the team expects to use EFS again, its plan should include creating that second workspace.